**What happens to pilot work when management changes**

Twelve engineers at a robotics startup spent two months piloting Claude Desktop on 3P, the desktop app on a third-party provider, with settings pushed by MDM. The company now switches to the Enterprise Admin Console, and Yuki wonders whether her pilot projects will survive.

Automatic import of earlier third-party sessions exists for computers like hers, which already ran Claude Desktop on 3P under an earlier configuration. It runs once per computer, in the background, and brings over local data such as sessions, projects, and memory. Her device should be on 5.11492.0 or later before she signs in, because earlier releases migrate fewer items.

It doesn't bring over claude.ai history. For her Claude Enterprise chats, Yuki still opens the import wizard at Settings > Import & export.